`svac_` is the prefix that begins service account IDs in the Claude API. A full ID looks like `svac_01SDCCSbTxrXDpWc1phhtcfK`. It identifies a service account, which is a named non-human identity within an organization. The ID appears in the `id` field of the `ServiceAccount` object, and it is the value supplied as the `service_account_id` path parameter of the Get Service Account endpoint, `GET /v1/organizations/service_accounts/{service_account_id}`.